A small team runs an experimental language-practice bot beside its main product. The admin wants two guardrails on the experiment: a ceiling on how much money it can use, and a cap on how fast it can draw on the Claude API. After setting one in the Claude Console, she looks for the other on the same screen and does not find it.

The experiment has its own workspace, the Claude Platform unit to which an organization can assign members, keys and resource limits. The two guardrails are the workspace's spend limits and its rate limits. These are set on different Claude Console pages.

Configuring the bot's workspace therefore takes two visits, one to the page for spend limits and one to the page for rate limits.